Imagine asking Claude to help with an integration that calls the Claude API, and wanting to hand it a brief reference first. There is no need to write such a summary from scratch, because Anthropic offers a concise API guide with Claude as its intended consumer. Look for it under the name "API primer for Claude ingestion". Its address is https://platform.claude.com/docs/en/claude_api_primer.